**Two quick ones on Managed Agents webhooks: does `session.outcome_evaluation_ended` mean grading is over for good, and what reports a broken MCP login?**

`session.outcome_evaluation_ended` fires when the outcome grader finishes one iteration, so read it as a per-iteration signal and fetch the session for its current state. It may also arrive after `session.status_idled`, because deliveries are unordered.

For the login, subscribe to `vault_credential.refresh_failed`. It reports that an MCP OAuth credential stored in a vault failed to refresh.

In Python, `event` comes from `client.beta.webhooks.unwrap()` and `alert_oncall` is your own function:

```python
data = event.data
match data.type:
    case "session.outcome_evaluation_ended":
        session = client.beta.sessions.retrieve(data.session_id)
    case "vault_credential.refresh_failed":
        alert_oncall(data.vault_credential_id)
```